A developer joins a bus-route planning startup that uses Claude Models on Google Cloud (Anthropic managed). Out of habit he reaches for the general flag that points a command at another address, plus the usual workspace flag.

Those two flags of the `ant` CLI, the Claude API's command-line tool, are the wrong pair here. `--base-url` is the general override for the API base URL, but for Claude Models on Google Cloud (Anthropic managed) a dedicated family replaces both it and `--workspace-id`:

- `--google-cloud-project`
- `--google-cloud-workspace-id`
- `--google-cloud-location`
- `--google-cloud-base-url`

With the startup's values held in shell variables of his own, a call looks like this:

```bash
ant messages create --model claude-opus-5-6 --max-tokens 1024 \
  --google-cloud-project "$PROJECT" \
  --google-cloud-workspace-id "$WORKSPACE" \
  --google-cloud-location "$LOCATION" \
  --google-cloud-base-url "$BASE_URL" ...
```

These are global flags, listed alongside `--format` and `--debug`.